Revoking Claude API access for just one of five Azure workloads is simple if each authenticates with its own managed identity and no two depend on the same authorization. Bundling all five under a shared match gives up that separation, since the one rule then stands behind every workload. For Microsoft Entra tokens exchanged through Workload Identity Federation, the structure that allows independent revocation is a separate federation rule per managed identity.